# Briefing: Opus 4.8 Arrives in Claude Code 2.1.154

Claude Code is Anthropic's agentic coding tool for the terminal and IDE. Version 2.1.154 introduced the Claude Opus 4.8 model, along with several changes to how sessions run.

**Effort.** Opus 4.8 defaulted to high effort, and `/effort xhigh` was available for the hardest tasks. The slider shown by `/effort` got new labels for clarity: "Speed" became "Faster" and "Intelligence" became "Smarter". The `/claude-api` skill gained Opus 4.8 support and guidance for migrating from 4.7 to 4.8.

**Fast mode.** On Opus 4.8, fast mode became available at a fraction of its previous cost, at 2x the standard rate for 2.5x the speed. The release also deprecated the environment variable `CLAUDE_CODE_OPUS_4_6_FAST_MODE_OVERRIDE`, with removal set for 06/01. Anyone who wanted fast mode on Opus 4.6 was told to switch models and then turn it on:

```
/model claude-opus-4-6[1m]
/fast on
```

**System prompt.** The lean system prompt became the default for all models except Haiku, Sonnet, and Opus 4.7 and earlier. The 2.1.154 changelog also said that Claude now reserved the multiple-choice question prompt for decisions it genuinely cannot make itself, instead of asking when it already has enough context to proceed.

**Dynamic workflows.** This feature debuted in the same version. A user asks Claude to create a workflow, and Claude orchestrates the work across tens to hundreds of agents in the background, which lets the user take on larger, more complex tasks. Running `/workflows` displays the user's runs.